**Q: How could the analyst in the assistant-ui × Claude Managed Agents quickstart ask me something and let me click an answer?**

The quickstart's CLAUDE.md, in `managed-agents/assistant-ui` of anthropics/claude-quickstarts, suggests an extension for this called the `ask_user` human tool. It is a custom tool whose card in the chat renders buttons. When you click one, the card answers with a `user.custom_tool_result` event built from your click, using assistant-ui's `addResult`.

The difference from the app's existing `show_chart` tool is who supplies the result. `show_chart` is auto-answered, while `ask_user` gets its answer from the person using the chat.